A new hire at a design agency is setting up the team's Slack bot on her laptop and can't find where to paste the identifiers for the agent. In the Slack bridge for Claude Managed Agents from Anthropic's claude-quickstarts repository, there is nothing to paste:

```bash
ngrok http 3000
ant auth login        # or export ANTHROPIC_API_KEY
ant apply agents environments
cp .env.example .env
```

`ant apply agents environments` creates the agent and the environment and records both IDs in `claude-lock.json`, which the bridge reads at startup. The `.env` file, copied from `.env.example`, is for the Slack secrets. She should note the public URL that `ngrok http 3000` gives her. Setting it as `BASE_URL` in `.env` is optional, and it makes the startup log print the two full webhook URLs.